**Tracking Zoom meeting status without polling**

To follow meeting status changes, an app can let Zoom send events to it. A small route takes the event body, processes it and returns status 200:

```javascript
app.post('/webhook', (req, res) => {
  handleEvent(req.body);
  res.status(200).send();
});
```

The discouraged alternative is a `setInterval` timer that calls `GET /users/${userId}/meetings` every 60,000 ms. This advice comes from the Zoom plugin's rate-limiting guide in anthropics/knowledge-work-plugins, which points to zoom-webhooks for implementation details and titles the practice "Use Webhooks Instead of Polling".